**Q: How much control do I get over what a Claude Managed Agents agent remembers? Can I pull it out?**

You can pull it out, because Claude Managed Agents stores memories as files. Anthropic names three things that this file format lets a developer do: export the memories, manage them through the API, and decide what an agent keeps. Memory here means the feature that lets an agent carry what it learns from one session into the next. It was announced in public beta for API accounts on April 23, 2026, in Anthropic's changelog on claude.com.